**Adding the scvi-tools skill as an individual Claude.ai user**

The `scvi-tools` skill, the scVI-Tools skill bundle for deep learning-based single-cell analysis, can be added by an individual user in Claude.ai. The user downloads the skill's ZIP file, opens skills in Claude and selects Add. Next, the user chooses the upload option and selects the ZIP file. If skills or Add is not visible, "Code execution" in Settings needs to be on; Team and Enterprise users contact their team admin.